Who at Anthropic looked, for what reason, at what time, at which item, and in whose organization or workspace: one record in the Compliance API Activity Feed holds all of this for a human view of covered content. The party is in `actor` and `accessor_department`, the reason in `reason_code`, the time in `accessed_at`, and the item in `resource_details`, alongside organization and workspace identifiers. These sit on top of the fields that standard activities have. Such a record comes from Access Transparency and is recognized by this line:

```json
"type": "anthropic_access"
```